Captions are showing up under the wrong dogs on an animal shelter's adoption site. The developer ran a bulk Claude job, appended each reply to a list, skipped the failed requests, and paired that list with the animals by position. One skipped request shifted everything after it.

Results from the Message Batches API carry `custom_id`, the label each request was given at creation, so outputs can be matched by name. In Python, the code iterates the results, keeps those whose type is `"succeeded"`, reads the message from `result.result.message`, and stores its text in a dict:

```python
results = {}
for result in client.messages.batches.results(batch.id):
    if result.result.type == "succeeded":
        msg = result.result.message
        results[result.custom_id] = next(
            (b.text for b in msg.content if b.type == "text"), "")
```

Requests that ended as `"errored"`, `"canceled"` or `"expired"` have no entry in this dict.